An author who is about to hand an Agent Skill to others has three broad questions to answer. Is the writing sound, with a specific description, a `SKILL.md` body (the Skill's main instructions for Claude) under 500 lines and a clear file layout? Does the bundled code handle errors, list its packages, use forward-slash paths and validate critical work? Has the Skill been evaluated, run on Haiku, Sonnet and Opus, used on real tasks and, if applicable, improved from team feedback? These questions match the three headings of Anthropic's pre-sharing checklist: core quality, code and scripts, and testing.